A Code tab that refuses to start, or runs without a Claude apps gateway policy's `code` settings, can point to the session machine. This happens on Claude Desktop 2.9939.2 or later under a policy with a `desktop` key, when the machine's managed settings fail to name the gateway or its connection isn't HTTPS on a private network. Refusal, explained in the reply to the prompt, occurs over HTTPS if Desktop bundles Claude Code v2.1.296 or later. Earlier bundled versions over HTTPS drop the settings with no notice in the session. Plain HTTP drops them on any bundled version.